Café owners connect their music-streaming accounts to a playlist-curation agent. Right after they authorize it, everything works. Later the agent can no longer edit playlists, and the developer's workaround is to ask owners to authorize it again.

The agent was moved to a self-hosted Claude Managed Agents server, where OAuth token refresh needs an allowed host. Refreshing means getting a new token from the provider's token endpoint. If the host of that endpoint isn't allowed, the refresh can't happen, and the agent loses access when its current token expires.

Find the host of the streaming provider's token endpoint and allow it on the server. Repeat this for each OAuth provider that the agents rely on, since each token endpoint's host has to be allowed.